**Claude Fable 5.2 and a mid-conversation advisor swap**

A conversation on Claude Fable 5.2 has thinking blocks in its history, and the next request switches the `model` of the beta advisor tool (the second model it consults) from `claude-fable-5-2` to `claude-mythos-5-2`. The Claude API answers with a 400. Removing the tool or altering `caching` has the same result, and Claude Mythos 5.2, Claude Opus 5.6 and Claude Sonnet 5.6 are treated alike on every account. The exception is setting `thinking.block_binding.prefix_mismatch_behavior` to `"drop_block"` (beta `thinking-binding-controls-2026-08-01`) from that request on. The source of the error is the history-editing check.